An aquarium's education team gets a weekly worksheet pack from Claude, and a developer is writing the last step: show which files a given job produced so teachers can download them. Every earlier call worked without thinking about headers, so none were planned for this one.

In Claude Managed Agents (beta), the agent writes deliverables to `/mnt/session/outputs/`, and the client finds them once the session is idle by calling the Files API's `files.list` with `scope_id=session.id`. Using `scope_id` on `files.list` requires the `managed-agents-2026-04-01` header.

It's easy to miss because the SDK sets that beta header automatically on all `client.beta.sessions.*` calls, which covers creating the session and sending `user.define_outcome`. The listing goes through the Files API, so make sure that request carries `managed-agents-2026-04-01` as well. This route doesn't apply to self-hosted sandboxes, which have no `/mnt/session/outputs/` directory.